**Q: My understanding is that fourth graders work with real primary sources in these Claude-built social studies lessons, just with some support. Is that right?**

Yes. For grades 3–5, Anthropic's `k12-lesson-plan-creation` skill calls for accessible primary sources with some scaffolding, such as sentence-level glosses on hard vocabulary, and it notes that photographs and short documents work well. Background knowledge can come from a short informational text in the Lexile 600–850 range or from a teacher-led mini-lecture. Students in this band answer the analysis questions in writing. The vocabulary list runs to 5–6 words, and students interact with those words before they read the sources.